**My input token counts went up a little after I made some tool calls async. Is the Claude API adding something?**

Yes. With async tools, your application answers a slow custom tool call at once with a running result (a `tool_result` with `status: "running"`) and sends the output later as a late result. The Claude API adds short text of its own to both kinds of result, and that text counts toward input tokens. For a late result, the addition grows with your output: one or two tokens for each line the tool produced. A late result with many lines therefore carries more added tokens than a one-line summary. Your code never writes this text and has nothing to parse.